Suppose an application built on the Claude API with Claude Opus 5.6 returns answers that run longer than its developer would like. The way to get briefer output is to work on the prompt so that it guides the model toward the length wanted. Anthropic's name for this approach is prompt engineering, and it is the recommended route whenever a developer prefers shorter responses from Claude.